Tool access, as Anthropic's Zero Trust for AI agents guide explains it, is what allows agents to interact with APIs, databases, file systems and external services. It includes the Model Context Protocol (MCP), which standardizes how agents connect to these resources. The guide warns that a compromised MCP stack can lead to data theft, malicious code execution and sabotage.